`marketplace_deleted` stands in for every plugin that goes with a marketplace. When a marketplace is deleted in claude.ai together with its plugins, a Claude Enterprise organization's Compliance API Activity Feed gets that one event and no per-plugin events. The event `claude_plugin_deleted` is reserved for a plugin deleted on its own, either through the Plugins API or in claude.ai.